Months ago, a research programmer named Owen opted into the large context window to have Claude Code read a sprawling simulation codebase. That project is over. He has now set `CLAUDE_CODE_DISABLE_1M_CONTEXT=1` to keep sessions within 200K, but his conversations aren't being held there, and Claude Code warns that the 200K limit isn't enforced.

The leftover opt-in is the cause. A `context-1m` beta requested through the `ANTHROPIC_BETAS` environment variable or the `--betas` flag still asks the API for the 1M window on a model that accepts that beta. If nothing compacts the session at 200K meanwhile, the conversation can grow past it even though `CLAUDE_CODE_DISABLE_1M_CONTEXT=1` is set.

Owen enforces the cap by giving auto-compaction, which compacts a conversation at a size threshold, an explicit boundary:

```bash
export CLAUDE_CODE_AUTO_COMPACT_WINDOW=200000
```

The `autoCompactWindow` setting with the value `200000` does the same.